To save a round trip, the developer of a smart-home assistant sends two things together when a user taps "Allow": the approval for unlocking the garage, and a short follow-up note typed by the user. On a self-hosted Claude Managed Agents server, the combined request comes back with a `400` error.

The approval is a `user.tool_confirmation` event, and on a self-hosted server each tool confirmation needs its own request. The server returns a `400` error if the event is sent with any of these:

- another confirmation
- a message
- a tool result

The assistant should send the `user.tool_confirmation` event alone and put the user's note in a separate request. Three pending approvals take three requests. There is one exception: the limit doesn't apply to sessions with async tools.